**The `actor_ids[]` query parameter**

`actor_ids[]` is an optional query parameter of `GET /v1/organizations/spend_limit_increase_requests`, the Claude API's beta organization endpoint for listing spend limit increase requests. It filters the results by requester. Its type is an array of strings, and each string is a tagged user ID that begins with `user_`, such as `user_01WxYzAbCdEfGhJkMnPqRsTu`.

```bash
curl -g "https://api.anthropic.com/v1/organizations/spend_limit_increase_requests?actor_ids[]=user_01WxYzAbCdEfGhJkMnPqRsTu" \
    -H 'anthropic-version: 2026-10-21' \
    -H "Authorization: Bearer $ANTHROPIC_API_KEY"
```